**Q: Two asks once the patent triage is done: draft claims for our own filing, and estimate what we'd owe if sued. Can `/ip-legal:fto-triage` do either?**

Neither is in scope for this freedom-to-operate triage skill, part of Anthropic's claude-for-legal ip-legal plugin. On drafting patent claims, the skill says "This plugin does not go there" and routes the work to prosecution counsel, so the limit covers the whole ip-legal plugin.

The skill also does not assess damages exposure, on the ground that "Damages modeling is an expert's job." Its memo does carry a willfulness note warning of enhanced damages under § 284, but that note is a warning rather than an assessment of exposure.